**Q: I inherited a Claude API project where most tools have `defer_loading` set. What is that doing?**

It's half of the tool search setup. A tool definition marked this way stays out of Claude's context window until Claude asks for it:

```
defer_loading: true
```

The other half is a tool search tool, which you add so that Claude can discover the deferred tools on demand. Check that your project includes one, because the setting and the search tool work as a pair.

The previous developer was probably trying to cut baseline context usage. With something like 50 tool schemas, loading all of them upfront takes space in the window, and deferring avoids that. The price is a small amount of latency: one extra turn to look up a tool.